**Change checklist: adding a feature to a service that already uses `fallbacks` on the Claude API**

Use this checklist when a service has server-side fallback in place and a pull request introduces another Claude Platform feature or a new deployment target. Server-side fallback is the mechanism in which the request itself carries a `fallbacks` field so that a refused request can be taken over by another model.

- [ ] **Feature interaction.** Claude Platform documents how the `fallbacks` field works alongside other features. The author has looked up the new feature in the server-side fallback requests reference and summarized the result in the pull request.

- [ ] **Settings per attempt.** If the change adds or alters a request setting, the author has traced it through the rules of the `fallbacks` field, which cover how settings resolve for each attempt. The description states the effective setting for the first attempt and for any fallback attempt.

- [ ] **New places for refusals.** Batches, threads, compaction and Managed Agents can all surface a refusal. When the change brings in one of them, the author has read how a refusal shows there, since each has its own documented description, and has extended the handling to cover it.

- [ ] **Fallback credit.** For services that redeem fallback credit, the handling of redemption is laid out per mode and per platform. A change of either one requires the author to confirm the entry that now applies.

A reviewer approves once each applicable box is ticked and each skipped box has a one-line reason.